# Questions and answers: Claude Code cloud session errors and when to retry

**My teleport found the cloud session but didn't open it. Which error do I have?**

Teleporting means pulling a cloud session into your terminal, and two messages cover a session that Claude Code located but couldn't load:

```text
Failed to fetch session from Sessions API: Failed to fetch session logs
```

```text
Couldn't load the history of cloud session session_01HJKLMNOPQRSTUVWXYZ. Check it at https://claude.ai/code/session_01HJKLMNOPQRSTUVWXYZ?from=cli
```

The first means that the conversation history couldn't be read from Anthropic's servers. The second means that the request for the history came back as not found.

**What do I do for each?**

For `Failed to fetch session from Sessions API`, repeat the teleport, and report the problem if it fails identically. For `Couldn't load the history of cloud session`, follow the link to check the session in a browser. Report the problem when the session opens in the browser and the same teleport still fails with that message.

**Where does the first message appear?**

It can follow `claude --teleport`, `/teleport`, or selecting the session from the `/tasks` list. Running `claude --teleport <session-id>` prints it and exits with code 1.

**Why did an older version open my session with nothing in it?**

Claude Code before v2.1.296 made no retry after a failed history read. It could then open the session with an empty conversation and report success without printing the error.

**Is retrying also right when the cloud environments service returns an empty or unexpected response?**

Yes. That error, which can follow `/remote-env`, is usually temporary, and Claude Code requests the environments list again on every attempt. Check status.claude.com for active incidents if it keeps appearing.